To let a user approve a file operation in the Claude tab of Claude Desktop on 3P, with an explanation shown in the approval prompt, an administrator can write a `PreToolUse` hook that returns `ask` for Claude's file tools. The prompt appears only from version 20.10192.0 onward, and it carries the reason that the hook supplied. On an older version, or when a scheduled task is running at its scheduled time, nobody is asked and the step is refused.